Esther's agency shut down the Claude workspace of a dissolved task force on Friday. On Monday, two former members who now work in housing policy report that they can't log in, and someone suggests simply turning the old workspace back on.

The lockout is expected behavior in Claude for Government. When an organization (a workspace holding users, seats, spend caps and settings) is deactivated, the users still in it are deactivated with it and cannot sign in. Routing rules that target it, which are the rules on the Identity and access page that place people in organizations, stop matching. Reactivating the organization later does not necessarily reactivate those users, so the suggested fix may not restore access. Before a future deactivation, Esther, as tenant administrator, can use a routing rule to move people who still need Claude into another organization.